Agent Skills from untrusted sources should never be deployed without a full audit. A malicious Skill can direct Claude to run arbitrary code, access sensitive files or transmit data externally. The standard for enterprise admins is to treat the installation of a Skill with the same rigor they apply to installing software on production systems.